**`--mcp-config` in the Claude Code Base Action**

`--mcp-config` is the flag that supplies MCP server configuration to the Claude Code Base Action (`anthropics/claude-code-base-action@beta`), the GitHub Action that runs Claude Code inside a workflow. The flag goes in the `claude_args` input, which passes arguments directly to the Claude CLI. Its value takes one of two forms: a path to a JSON file or an inline JSON string. This step uses a file path:

```yaml
- name: Run Claude Code with MCP config file
  uses: anthropics/claude-code-base-action@beta
  with:
    prompt: "Your prompt here"
    claude_args: |
      --mcp-config "path/to/mcp-config.json"
      --allowedTools "Bash(git:*),Read,Glob,Grep"
    anthropic_api_key: ${{ secrets.ANTHROPIC_API_KEY }}
```